**How do I turn off the Bash tool from a Claude Code mod and tell Claude why?**

Register a `tool.call` hook (event handler) with a filter for Bash, and return a `deny` result:

```javascript
on('tool.call', { tool: 'Bash' }, async () => {
  return { deny: 'Bash is turned off in this project. Use the file tools.' }
})
```

This hook never calls `next`, the next handler in the chain, so the command doesn't run. Claude reads the `deny` text instead.

The filter covers only the Bash tool. Claude can also run shell commands with the Monitor tool, so to block shell commands, list both, as in `{ tool: ['Bash', 'Monitor'] }`. Add `'PowerShell'` too if anyone runs the mod on Windows or with the PowerShell tool turned on.